**Network egress permissions and Claude Cowork**

Network egress permissions, the organization's network access settings, are respected by Claude Cowork as they currently stand. Team and Enterprise organizations should review them before enabling Cowork, in **Organization settings > Capabilities** under **Code execution**. Their scope has exceptions: they don't apply to the web fetch tool, the web search tool, or MCPs, and Claude in Chrome is included among those MCPs.